A hotel group's revenue manager, Kenji, wants daily bookings grouped by month. He copied a query from a colleague who uses BigQuery, but his own warehouse is Snowflake, and he wonders whether the date part carries over.

It needs rewriting. Reducing a date to its month is called truncation, and the SQL dialect reference in the data-context-extractor skill of the data plugin (Anthropic's knowledge-work-plugins repository) shows a different form per dialect:

```sql
-- BigQuery
DATE_TRUNC(date_col, MONTH)
-- Snowflake and Databricks
DATE_TRUNC('MONTH', date_col)
-- PostgreSQL/Redshift
DATE_TRUNC('month', date_col)
-- MySQL
DATE_FORMAT(date_col, '%Y-%m-01')
```

BigQuery puts the column first and leaves the unit unquoted. Snowflake, Databricks and PostgreSQL/Redshift put the quoted unit first, with PostgreSQL/Redshift shown in lowercase. MySQL uses `DATE_FORMAT` for truncation. Kenji should swap the arguments and quote `'MONTH'`.